Extended thinking narrows four other request fields on Claude Platform. The first is `tool_choice`, which can be only `auto` or `none` with this deprecated setting (thinking type `"enabled"` and a `budget_tokens` budget). The other three are the sampling parameters `temperature`, `top_p`, and `top_k`, all of which are limited while thinking is on. The details of those limits are covered under sampling parameters in thinking configuration.